**Worked example: a draft that follows the wrong engagement**

Suppose a developer builds a Zoom Contact Center web app in which an agent drafts replies. The app keeps one draft variable. When the agent switches from one chat to another, the first draft appears in the second conversation. The Contact Center runbook in the partner-built Zoom plugin, from Anthropic's knowledge-work-plugins repository, identifies the faulty assumption. A single app instance can receive multiple engagement contexts, so chat, SMS and email workflows should not assume only one active engagement. Draft and workflow state belongs under `engagementId`.

The developer compares the app with the runbook's web app order:

```
1. zoomSdk.config(...)
2. getEngagementContext() and getEngagementStatus()
3. subscribe to onEngagementContextChange and onEngagementStatusChange
4. persist state keyed by engagementId
```

The first three steps are present and the fourth is missing, so the developer stores each draft by `engagementId`.

Next come the runbook's quick probes. The developer confirms that the app context and status APIs return valid values, that engagement events fire when the agent switches engagements, and that no CSP or domain allow-list blocks affect the web integration. The remaining probe checks that chat, video and scheduled callback can each be started and ended once without stale state.

Had the symptom been different, the runbook's decision tree would have led elsewhere. An app that received no engagement data at all would suggest missing SDK `config` capabilities or the wrong runtime context. A channel UI that never opened would suggest an invalid `entryId`/`apiKey`, missing init, or the wrong service/channel mapping.